Toolset-wide defaults and single-tool settings live in one object when a Claude Managed Agents (beta) agent is set up from C#. A default such as the permission policy is placed in `DefaultConfig`; a setting for one tool, like disabling web fetch, is an entry in the `Configs` list. That object is a `BetaManagedAgentsAgentToolset20260401Params`, handed to `client.Beta.Agents.Create` as `Tools = [toolset]`.

```csharp
var toolset = new BetaManagedAgentsAgentToolset20260401Params
{
    DefaultConfig = new() { PermissionPolicy = new BetaManagedAgentsAutoPolicy() },
    Configs =
    [
        new BetaManagedAgentsWebFetchToolConfigParams { Enabled = false },
    ],
};
```